**Q: I know the MCP spec well. Does Claude's MCP connector implement the whole thing?**

No. Out of the feature set in the Model Context Protocol (MCP) specification, the MCP connector currently supports only tool calls. The connector is the beta Claude Platform feature that attaches remote MCP servers to a Messages API request without a separate MCP client. What it gives Claude is access to a server's tools, which you enable and configure with an `mcp_toolset` entry in the `tools` array. If your server offers other parts of the specification, those are not currently supported through the connector, so check that what you need is exposed as a tool.